**Visual analysis in Agent Skills**

Visual analysis is an authoring technique for Agent Skills, the directories of instructions and scripts that Claude loads on demand. It applies whenever a Skill's inputs can be rendered as images. The Skill converts the input, and Claude's vision capabilities then analyze layout and structure. For a PDF form, the instructions can read:

````markdown
## Form layout analysis

1. Convert PDF to images:
   ```bash
   python scripts/pdf_to_images.py form.pdf
   ```

2. Analyze each page image to identify form fields
3. Claude can see field locations and types visually
````

The Skill author has to write `pdf_to_images.py`.